Noor's onboarding script invites an engineer to her company's Claude Console organization and immediately tries to raise that person's role and add them to a workspace. The lookup between those steps comes back empty.

This is expected Admin API behavior. An invited person appears in `client.beta.organization.users.list()` only after accepting the invite. While the invite is pending, there is no user to promote or add to a workspace. The list can be filtered by email, so the script can check for one person and skip the later steps (Python SDK, `anthropic>=1.1.0`):

```python
import anthropic

client = anthropic.Anthropic(profile="admin")
INVITE_EMAIL = "engineer@example.com"
teammate = next(iter(client.beta.organization.users.list(email=INVITE_EMAIL)), None)
if teammate is None:
    print(f"{INVITE_EMAIL} hasn't accepted yet, nothing to promote")
else:
    client.beta.organization.users.update(teammate.id, role="developer")
```

Noor runs this part again after the engineer accepts, and the promotion goes through then.